Missing permissions or a disabled service are two things to check when Claude Code still shows `Google Cloud authentication failed` after a credential refresh on Claude Models on Google Cloud (Anthropic managed). Both checks concern the project named in the `GCP project` line of `/status`, and a project admin can be asked to fix either one. The service that has to be enabled there is `claude.googleapis.com`. The Google account or service account running Claude Code must hold `roles/claude.user` or `roles/claude.admin` on that project.